Your Transcripts stay unreadable to the people at Anthropic who handle a Safety Case, a potential policy violation that your own team reviews in the Enterprise Frontier Safeguards beta. They work from limited details such as the case's ID, category and any proposed action. This follows from a setting that the beta requires to be off. That setting lets a small, specialized Anthropic team review the findings of automated safety monitoring, can remain on only for workspaces on Anthropic-managed storage, and is named Anthropic Human Review.